# Test plan for a progress-update renderer in Python

This plan covers the loop that displays a Messages API response from Claude Opus 5.5 in a Python SDK app. The request sets `thinking.display` to `"updates"` and sends the `thinking-display-updates-2026-08-18` beta, which the setting requires while in beta. Progress updates are Claude's short notes between tool calls.

```python
for block in response.content:
    match block.type:
        case "thinking" if block.thinking:
            print(f"Update: {block.thinking}")
        case "tool_use":
            print(f"Tool call: {block.name}")
        case "text":
            print(block.text)
```

| Case | Blocks in `response.content` | Expected output |
|---|---|---|
| Update present | A thinking block with text, then `tool_use` | An `Update:` line, then a `Tool call:` line |
| Reasoning present | An empty thinking block | Nothing for that block |
| Update skipped | `tool_use` with no note before it | Only the `Tool call:` line |
| Remark as text | A text block | The remark, printed through `block.text` |
| Display setting omitted | An empty thinking block, then `tool_use` | Only the `Tool call:` line |

The first row holds because an update is a separate thinking block that sits directly before the call it introduces. The second row depends on the guard `if block.thinking`: the `"updates"` value fills in update blocks and leaves reasoning blocks empty, so text in a thinking block is safe to show as status.

Rows three and four are normal behavior. Claude Opus 5.5 can skip an update or put a short remark in a text block, and the renderer must handle both. The last row reproduces the default, in which the update block arrives empty and a text-only app looks silent.